EFS offered through a platform goes one level deep. Enterprise Frontier Safeguards (EFS) for customer traffic (beta) lets a company that serves Claude give eligible customers supported models, with safety data stored in a bucket held by the company or the customer. If one of those customers serves Claude to customers of its own, the second-level customers can't get EFS through the platform.